A school office manager named Ruth wants Claude Cowork to follow her checklist for the weekly parent bulletin. She has held off because she has no code to contribute and no slide templates, and she figures a proper setup needs those.

It doesn't. A Claude Cowork skill, a reusable folder that teaches Claude how to do a type of work, can use any combination of four file kinds: instructions in SKILL.md, assets (raw materials such as logos), references (examples of good output) and scripts (small pieces of runnable code). Some skills consist of a SKILL.md file alone, which is perfectly fine for some processes. Others pair SKILL.md with a brand asset folder, and others contain all four.

The mix should follow the work: include what is needed and nothing more. Ruth's checklist can be a SKILL.md file by itself.